The `/doctor` checkup in Claude Code flags oversized memory files and unused extensions, while `/context` shows how many tokens MCP tools use. Both help track down stale instructions: large or outdated `CLAUDE.md` files and MCP tool definitions take up context and can steer responses. Before v2.1.205, `/doctor` opened a diagnostics screen that flagged oversized memory files and subagent definitions.